`egressProxyUrl` is a managed-configuration key of Claude Desktop on 3P, shown in the app as Proxy server URL. It takes a string and has existed since version 1.44121.1. When it is set, the app's traffic and the agent's traffic go through the named HTTP proxy instead of following the operating system's proxy settings. The key sets a route and is not a network access control. If the proxy is unreachable, requests fail and do not fall back to a direct connection.